Launch went well at a market research firm, but two months later the IT director has stopped sending updates, and executives ask in the hallway whether anyone still uses the thing. He needs a routine he can put on a calendar.

Managing Claude Cowork, the Claude product for delegating multi-step tasks, continues on three rhythms. Regularly, share tips and feature spotlights, such as new plugins (bundles of skills, connectors and subagents), scheduled task patterns (tasks that run on demand or on a chosen cadence) and Chrome workflows (Claude's capabilities used directly in the browser). Monthly, publish usage updates to leadership based on the success metrics defined for the rollout, which cover whether people use Cowork, how deeply, and whether it pays off. Quarterly, run a review to assess adoption progress and recalibrate targets.